The triage-nda skill in Anthropic's legal plugin rates a non-disclosure agreement GREEN (standard approval) only when every one of ten conditions holds: it is mutual, or unilateral in the appropriate direction; all standard carveouts (exclusions from confidentiality) are present; the term is 1-3 years with 2-5 years' survival; it has no non-solicitation, non-compete or exclusivity; any residuals clause is narrowly scoped; governing law is reasonable; remedies are standard, without liquidated damages; permitted disclosures include employees, contractors and advisors; return/destruction has a legal/compliance retention exception; and confidential information is defined with reasonable scope.